Section 8.3.9, Reporting of Pregnancy, of the clinical protocol template in Anthropic's clinical-trial-protocol skill (anthropics/healthcare repository) states that "Pregnancy is not an adverse event." It adds that some studies will require unique considerations if a pregnancy occurs during the study. Protocol writers include content under 8.3.9 when it is applicable to their trial, and otherwise note it as not applicable.